**Q: In Claude Code, I believe the "always allow" suggestion for a chained bash command looks at each piece separately. Correct?**

Correct, as of Claude Code 2.1.59. That release improved the "always allow" prefix suggestions for compound bash commands, which are several subcommands joined on one line. The changelog gives this example:

```bash
cd /tmp && git fetch && git push
```

Version 2.1.59 computes smarter per-subcommand prefixes for a line like this instead of treating the whole command as one. In the example, the subcommands are `cd /tmp`, `git fetch` and `git push`, and the prefix suggestions are worked out at that level.